**What happens when no metrics are declared**

An eval for a Claude-powered app can produce a report in the `/claude-api hillclimb` workflow without any score definitions, because the report infers them from the union of grade keys across the results. To override that inference, describe each score explicitly: give its identifier, its type (such as `binary`, `judge` or `float`) and, optionally, a display label or preferred direction.

```json
{"id": "verbosity", "kind": "float", "better": "lower"}
```

Objects like this one go in the `metrics` list of `_state.json`, the loop's state and report config file.